# How to handle a budget stop in a Managed Agents session with async tools

Async tools in Claude Managed Agents (beta header `managed-agents-2026-04-01`) let the agent start scripts that call its tools. When the primary thread stops at the session's budget, scripts can still be open, and the steps below follow what happens next.

**1. Hold new messages.** A message sent at the budget gets a 400 error. If the API accepted one just before the cap, it waits at least until you raise or remove the budget.

**2. Expect no events for new calls.** Calls that scripts try to make after the budget stop fail, and those failures have no event.

**3. Wait for the idle event and read its reason.** With no message arriving, a thread goes idle after a stop once each script has either ended or needs an answer. The exception is an error that comes as a thread starts to run again. If no script is open, the reason is the stop's own, here `budget_reached`. If a call waits on you, the reason is `requires_action`.

**4. Answer the waiting call.** After your answer, the script either continues or the server ends it. An idle event with `budget_reached` follows once no script is open.

**5. Keep this logic specific to the budget.** Other stops share the first rule: with no script open, the idle event has their own reason, such as `retries_exhausted`. They differ once the thread has gone idle with `requires_action`. No later idle event has the stop's own reason in that case, so code that waits for one never receives it. A subagent's thread doesn't terminate, and the agent can continue after your answer or message.